**Comparison: Smartsheet connector tools that read and tools that change data**

The tools of the Smartsheet connector in the Claude marketplace can be sorted by the object they handle and by whether their names describe reading or changing it. The table covers sheets, rows, columns, comments, discussions and dashboards.

| Object | Reads | Changes |
|---|---|---|
| Sheet information and history | `get_sheet_summary`, `get_cell_history`, `get_sheet_version` | none listed |
| Rows | none listed | `add_rows`, `update_rows`, `delete_rows` |
| Columns | `get_columns` | `add_columns`, `update_column`, `delete_column` |
| Comments | none listed | `add_comment`, `update_comment`, `delete_comment` |
| Discussions | `get_discussion`, `list_discussions` | `create_discussion`, `delete_discussion` |
| Dashboards | `list_dashboards`, `get_dashboard` | none listed |

Several patterns appear in the comparison. Rows, columns and comments each have a tool to add, a tool to update and a tool to delete. Discussions differ: they can be created, retrieved, listed and deleted, but no update tool is listed for them. Dashboards have exactly two tools, one that lists them and one that gets a dashboard, and neither name describes an edit. The three tools for a sheet's summary, cell history and version all begin with `get_`.

The names vary between singular and plural. All three row tools use the plural `rows`. Among column tools, `get_columns` and `add_columns` are plural, whereas `update_column` and `delete_column` are singular. The comment tools all use the singular `comment`.